Deshawn is adding live assistance to a web form that has inputs for name, email, SSN and account number. He wants the support agent to help with the form without seeing the last two fields.

The Zoom plugin's customer support co-browsing guide (anthropics/knowledge-work-plugins on GitHub) handles an example form with these same fields. It uses the Zoom Cobrowse SDK setting `piiMask`, which hides the matched fields from the agent, in two steps. First, the sensitive inputs get a class:

```html
<input name="ssn" class="pii-mask" placeholder="SSN">
<input name="account" class="pii-mask" placeholder="Account Number">
```

Second, the settings passed to `ZoomCobrowseSDK.init` target that class with a CSS selector:

```javascript
piiMask: {
  maskType: "custom_input",
  maskCssSelectors: ".pii-mask"  // Hide sensitive fields from agent
}
```

In the guide's example, the name and email inputs do not carry the `pii-mask` class.